**Running the removal command from the Terraform file header**

The header of your bucket's Terraform file holds a removal command that drops only the IAM roles and their policies, so the data in your Amazon S3 bucket is kept. In Enterprise Frontier Safeguards (EFS, beta), run it as the last retirement step, once the storage destination's delete is done or your Anthropic account team says so. Run it in the file's folder with the region and values from setup. Terraform will warn about `-target`, which is expected. Type `yes` only when every planned resource is an `aws_iam_role` or an `aws_iam_role_policy`.